**Brace expansion in Claude Code rule `paths`**

Brace expansion lets one pattern in a rule's `paths` list cover several alternatives, and the list can hold multiple patterns:

```markdown
---
paths:
  - "src/**/*.{ts,tsx}"
  - "lib/**/*.ts"
  - "tests/**/*.test.ts"
---
```

Every brace group multiplies the count: `src/*.{ts,tsx}` becomes two patterns and `{a,b}/{c,d}/*.{ts,tsx}` becomes eight. One budget of 1,000 expanded patterns and 4 MiB covers a rule's entire list, and patterns without braces aren't counted. Claude Code leaves a pattern unexpanded if it would exceed the budget, and its literal braces then match no files.